"Students will figure out [DCI element] by using [SEP] to make sense of [phenomenon]" is the wording pattern for an objective once a science lesson is confirmed to use OpenSciEd. Its slots take an element of the Disciplinary Core Idea (DCI), a Science and Engineering Practice (SEP) and the lesson's phenomenon. Whether or not OpenSciEd applies, one objective serves every tier of students. Both rules govern the Learning Objective part of the teacher plan produced by `k12-lesson-differentiation`, Anthropic's skill for adapting K-12 lessons into tiers.